A cleaning supplier's contract at a hotel group comes up for renewal next month, and the purchasing manager has a new proposal on his desk but no structured view of whether to sign it. The Operations plugin from Anthropic's anthropics/knowledge-work-plugins repository has a slash command for evaluating a vendor:

```
/vendor-review
```

The command covers cost analysis, risk assessment, a contract summary and a renewal recommendation. To start it, the manager provides the vendor name or the contract details, or he uploads the proposal. What he gets back is a structured evaluation with cost analysis, risk flags and a recommendation.

No integration is required, since the command works from the details and files he supplies. Connecting procurement and knowledge base tools through MCP "supercharges" vendor reviews.